# What quick entry needs: platform and running app

Quick entry is the feature of Claude Desktop on Mac that lets a person reach Claude from any application, by default with a double-tap of the Option key, and start a chat, attach a screenshot or window, or dictate a message. Two conditions decide whether it works on a given computer.

The first is the operating system. At present, quick entry exists only on macOS. Someone on Windows can use Claude Desktop, but the quick entry features are not part of it there. On a Mac, quick entry needs macOS 12 or later, and voice dictation needs macOS 14 or later. Every plan is covered: Free, Pro, Max, Ultra, Team, and Enterprise.

The second is that Claude Desktop has to be running. Running does not mean visible, though. The app may sit in the background with no Claude window on screen, and the shortcut still brings up the text box over whatever you are doing. If the app has been quit, quick entry is unavailable until it is running again.

Voice dictation follows the same running-app rule and adds a speech step. Once the voice shortcut is enabled, pressing Caps Lock starts dictation, and your words appear as text in real time while you speak. A second press stops it. What Claude receives is that transcribed text, sent as part of your message in the same way as anything you type.